A fashion house owns four labels, each with a Claude organization under one parent. A head-office developer needs the files of an add-on that a pattern cutter at one label built for herself, and he holds no key created in that label's organization.

The Plugins API handles this with a `read:org_audit` or `read:compliance_org_data` key bound to the parent organization. Adding `organization_id` lets it download members' personal plugin files in any organization under that parent that has access to the API:

```
GET /v1/organizations/plugins/{plugin_id}/versions/{version}/content?organization_id={organization_id}
```

`read:compliance_org_data` grants reads only while the Compliance API is on. A record of the download in the Compliance API Activity Feed is possible, though not guaranteed.

Access is for Claude Enterprise organizations only; Claude Console organizations and those with HIPAA readiness enabled are excluded.